A drone mapping company builds a weekly digest of label changes on its Claude projects, so that team leads can see new survey regions and reassigned work. One reassignment is visible on the project but absent from the digest.

The digest can draw on the Compliance API Activity Feed. Each project tag request to the Claude Admin API (beta, header `ce-project-tags-2026-10-09`) that changes something adds one activity. Its `type` is `claude_project_tag_key_values_updated` when a value is added to a tag key's list, and `claude_project_tags_updated` when tags are set or removed on a project.

The gap has a possible explanation: if a request returns a `503` error but did make the change, the feed might have no activity for it. The labeling script can log its `503` responses, and the digest can confirm those projects with Get Project Tags, `GET /projects/{claude_project_id}/tags` under `https://api.anthropic.com/v1/organizations/apps`.